**Q: How many tools does the Brightcove MCP server give Claude, and will it delete things without asking me?**

A: The Brightcove MCP server exposes roughly 460 tools across the Brightcove platform. Its listing in the Claude marketplace splits them into two kinds by how they run. Read-only tools run immediately, with no confirmation step. Tools that change or delete data are marked as destructive, and the listing says that because of this marking "your assistant asks for confirmation before it runs them." The destructive label therefore covers changes as well as deletions, so an update to existing data also prompts a confirmation request.